**Trying cURL and the SDK side by side**

A developer exploring Linked billing, the beta that charges Claude API requests to a customer's organization, might send cURL requests in one terminal and run SDK or CLI code in another. The two terminals need different environments. cURL needs an access token for the operator service account, which is the account the back end sends requests as. The SDK and CLI rely on federation, and an access token set in their environment would override it. The token therefore belongs in the cURL terminal alone, in `ANTHROPIC_AUTH_TOKEN`.